**Can Claude tell me whether we even qualify for a grant?**

*Last spring I spent two weeks on an application and then discovered we weren't eligible. Never again! How do I screen these first?*

Use the /funder-and-grant-research skill in Claude for Nonprofits (in Claude Cowork) before you invest time in the application. Share the funder's request for proposals along with documents that describe your organization. Claude goes through the funder's requirements and gives each one a rating: "Met", "Not met", or "Can't tell yet". A "Can't tell yet" rating calls for a second round. For each requirement marked that way, share the information that's missing and ask Claude to check again.